# Troubleshooting: a Claude Code or Cowork task paused before finishing (Claude Enterprise)

**Symptom.** A multi-step task in Claude Code or Claude Cowork stops partway, and new requests are blocked.

**Possible cause 1: you reached your own spend limit.** Claude notifies you in the product as you get near the limit. When you hit it, the request already in flight completes and the following requests are blocked, so a task made of many steps can halt in the middle.

**Possible cause 2: your group's pooled budget ran out.** If your group shares a pooled budget, usage can pause once the pool is spent, even though you have room left under your personal limit.

**Is the work gone?** No. Everything produced up to that point is kept.

**What to do**

1. Open Settings → Usage to check your own usage.
2. If you have hit your limit, click "Request more usage". The increase request goes to your admins from inside Claude.
3. Pick the task back up as soon as an admin raises the limit. Otherwise, limits reset at 00:00 UTC on the 1st of the month.

**Why it happened sooner than expected.** Usage in Claude Enterprise is counted in tokens. Long prompts and long conversations use more of them, and Claude Code and Cowork sessions are significantly more token-intensive than chat. One long coding session can consume many more tokens than a typical chat session.

**One setting to check next time.** The effort level is shown next to the model name. A higher level gives more thorough responses and consumes more tokens, so choose the level that the task calls for.